A customer service director is preparing a board slide and needs a published figure for how much support a bank has managed to resolve without a human agent. Anthropic's customer story about bunq, the European neobank, supplies one. According to the story, Claude's advanced reasoning raised bunq's automated resolution rate by 8%, and that lifted bunq's total automation to over 80% of all support tickets. The story adds that bunq's users get faster, more reliable answers without waiting in queues or working through complex phone trees. On the slide, the director should present both numbers as reported results from bunq: an 8% improvement in automated resolution and more than 80% of tickets automated overall.